Ingrid's chat bot posts a message to her museum's IT channel whenever an MCP tunnel is retired. One morning it crashes while formatting the tunnel's name, because the value it expected to be text was empty.

The field involved is `display_name` in the `BetaOrganizationTunnel` object, which the Claude Admin API's beta Archive Tunnel endpoint returns. It is a human-readable name of 1–255 characters, such as `"Production"`, but it is `null` when the name is unset or withheld. A `null` therefore does not prove that nobody named the tunnel.

Ingrid should handle both cases: allow for names up to 255 characters, and fall back on the tunnel's `id` or `domain`, which are always strings, when `display_name` is `null`. The endpoint, `POST /v1/organizations/tunnels/{tunnel_id}/archive`, is deprecated in favor of `/v1/tunnels` on the Claude API.